**Todo tracking in the Claude Agent SDK**

Todo tracking lets an Agent SDK application see how Claude progresses through multi-step work. In a session that has the task-tracking tools, Claude keeps a written todo list and updates each item's status as it works. Every change reaches the message stream as a structured tool call, which the application can log or turn into its own progress display. The tools are available by default on Claude Opus 4.7, Claude Sonnet 4.6, Claude Haiku 4.5 and earlier models. Sessions on other models have to be opted in.